The `clear_at: "next_user_message"` setting makes a Claude Messages API system message turn-scoped, meant for one turn only, and restricts it to text. It needs the beta header `mid-conversation-system-clear-at-2026-08-21` and a model that supports mid-conversation system messages.

```json
{
  "role": "system",
  "content": "Keep this reply to three bullet points.",
  "clear_at": "next_user_message"
}
```

Four things are disallowed on it: `tool_addition` blocks, `tool_removal` blocks, `output_config` and `cache_control`. Tool blocks and `output_config` go in a separate `role: "system"` message without `clear_at`.